`/etc/claude-desktop/managed-settings.json` is the JSON file that connects Claude Desktop on Linux to Claude for Government. Its keys sit at the top level:

```json
{
  "bootstrapUrl": "https://<claude-for-government-host>/gateway-api/user/bootstrap",
  "disableDeploymentModeChooser": true
}
```

The agency's Claude for Government host replaces the placeholder. A third key, `"deploymentMode": "3p"`, is added once the device runs Claude Desktop 4.16336.0 or later and not before, because earlier versions treat a key they don't recognize in this file as an error.